`model_context_window_exceeded` is a stop reason, one of the values that report why a Claude response ended. The Anthropic Ruby SDK added it in version 1.58.0, released on 2026-07-23, and it was the only feature listed for that release. Ruby code that handles stop reasons by value has this one defined in the SDK from version 1.58.0.